**Self-test: managing Claude Message Batches from Java**

These four exercises cover the Message Batches API in the Claude Java SDK. A batch is a group of Messages API requests that Claude processes asynchronously. Assume `client` is an SDK client and `batch` is a `MessageBatch` created earlier.

1. Write the call that cancels `batch`, and name the type it returns.
2. What does `processingStatus()` print on the object returned by that call?
3. Print the ID of every batch in one statement, with no manual page handling.
4. A colleague creates a batch through `client.beta().messages().batches()` because it needs a beta feature. Which types represent the batch and each individual response?

**Answers**

1. Pass the ID to `cancel`. The return value is a `MessageBatch`.

```java
MessageBatch canceled = client.messages().batches().cancel(batch.id());
```

2. It prints `canceling`. The returned object reports the cancellation as in progress.

```java
System.out.println(canceled.processingStatus()); // canceling
```

3. Call `list()` and chain `autoPager()`, which carries the iteration from one page of batches to the next.

```java
client.messages().batches().list().autoPager().forEach(b -> System.out.println(b.id()));
```

4. On the beta path the batch is a `BetaMessageBatch`, and each response is a `BetaMessageBatchIndividualResponse`. They take the places of `MessageBatch` and `MessageBatchIndividualResponse`. The prefix is added to result classes alone. Params classes such as `BatchCreateParams` stay unprefixed, so an answer that renames them is wrong.

A common slip on the first exercise is passing the whole `batch` object where `batch.id()` is expected. On the fourth, the usual slip is keeping the standard result types after the client path has changed.